A penetration tester reviewing a Windows agent setup asks a familiar question: could confined code get another part of the system to launch a process for it, one that lives outside the confinement?

For Anthropic Sandbox Runtime (srt), whose Windows support is alpha, the README says that running under a distinct user SID (security identifier) structurally closes this surrogate-spawn class of escape. It names Task Scheduler, `PROC_THREAD_ATTRIBUTE_PARENT_PROCESS` onto a broker-owned process, BITS, and out-of-process COM with `RunAs="Interactive User"`. The reasoning is that any process the child manages to spawn out-of-band still carries the `srt-sandbox` SID. The connections it makes itself stay subject to the Windows Filtering Platform (WFP) egress fence, and it has no rights on the calling user's files. Traffic that a system service carries for such a process is a separate matter, listed among the known limitations.